Priya is writing an internal admin tool for her company's Claude API organization, and before she designs its menu she wants to know everything the tool can do with keys the organization registers from outside. The External Keys endpoints of the Claude API cover this. They all sit under `/v1/organizations/external_keys` and act on an organization's external key configs. There are six operations, so her menu needs six entries: create, list, get, update, delete and validate.

```
POST   /v1/organizations/external_keys
GET    /v1/organizations/external_keys
GET    /v1/organizations/external_keys/{external_key_id}
POST   /v1/organizations/external_keys/{external_key_id}
DELETE /v1/organizations/external_keys/{external_key_id}
POST   /v1/organizations/external_keys/{external_key_id}/validate
```

Create and list use the base path. Get, update, delete and validate add the config's `external_key_id` to the path.